**Glossary: Terms Behind Fine-Grained Tool Streaming Availability**

**Fine-grained tool streaming.** A Claude Platform feature that sends a tool's input to the client while Claude is still generating it. The server neither buffers the input nor validates it as JSON, so the first fragment of a large parameter arrives sooner, and the assembled string can be partial or invalid JSON.

**`eager_input_streaming`.** The optional field on a user-defined tool that turns the feature on when it is `true` and the request streams.

**Messages API.** The API that supports fine-grained tool streaming. Its status for the feature is Available, and the model coverage is all models.

**`/v1/messages`.** The endpoint to which the feature's data handling terms apply. Those terms are eligibility for HIPAA readiness and eligibility for zero data retention, the latter with restrictions for Covered Models.

**Platform.** A place where the Messages API can be called with this feature. There are seven: the Claude API, Amazon Bedrock, Amazon Bedrock (bedrock-runtime), Claude Platform on AWS, Claude Models on Google Cloud (Anthropic managed), Claude Models on Google Cloud (Google managed), and Microsoft Foundry. Amazon Bedrock and Amazon Bedrock (bedrock-runtime) count as separate entries, as do the two Google Cloud offerings.

**Zero data retention (ZDR) status.** For fine-grained tool streaming, the status is Eligible, with a qualification: restrictions apply to Covered Models.

**HIPAA status.** For fine-grained tool streaming, the status is Eligible. The Covered Models qualification is attached to the ZDR status, not to this one.

**Covered Models.** The name of the group of models for which the feature's ZDR eligibility carries restrictions.